"I never switched that on," said the developer of a community-garden plot allocator, after learning that his lead agent was able to launch large parallel runs. His configuration listed two helpers and said nothing else.

Silence means on. In a Claude Managed Agents (beta) `multiagent` block of type `multiagent_20261001`, dynamic workflows, which handle work with many pieces such as hundreds of documents, stay on unless `workflows` is `{"type": "disabled"}`. Omitting the member turns nothing off.

The usual course is to write the choice down and add a `system` prompt line on when to start a run, for example "For more than a few dozen applications, start a workflow run." In Python:

```python
"workflows": {"type": "enabled"}
```

With workflows on, the session should get a budget. The exceptions are cases where workflows are unwanted or the agent's cost has to be kept down. The volunteer-funded garden fits the second:

```python
"workflows": {"type": "disabled"}
```